Six million customers, and a fiber-powered network reaching roughly 12 million homes and businesses, describe the scale of the third-largest cable provider in the United States. That provider is Cox Communications, which is family-owned. In the headline of its customer Q&A dated June 25, 2026, Anthropic calls Cox the largest privately-held telecom company in the US, and the same page lists two partners, Accenture and AWS.